**Safety Cases API on Claude Platform: 403 on a message read**

A 403 error on a message read (a request to read a flagged message) is fixed on Claude Platform by sending an access token for flagged messages. The token needs the `flagged_messages:read` scope, and its user or service account needs the admin role. If `ANTHROPIC_API_KEY` and `ANTHROPIC_AUTH_TOKEN` hold other credentials, unset them:

```bash
unset ANTHROPIC_API_KEY ANTHROPIC_AUTH_TOKEN
```

Organizations with an IP allowlist must also send the request from an address on that list.